Channels shared with another company get no replies from Claude until someone with the right role turns it on there. That person must be an Owner of the Claude organization or one of its Claude Tag admins, and Claude's access in the channel remains limited afterward. Shared channels of this kind are called Slack Connect channels, and the rule is part of how Claude Tag, the Claude app for Slack, behaves.